An energy-usage reporting tool has a small helper that runs inside the agent's environment and posts "next step" messages back to the session, using a credential it found there. The posts are refused, and the developer's logs show a 403.

This is how Claude Managed Agents (beta, header `managed-agents-2026-04-01`) treats such credentials in a session with async tools, which are set with the `async_tools` field at creation. The API rejects a `user.message` event when the request uses a credential that Anthropic issued to the agent's environment, or one that Anthropic limited to a single session. The status is 403 or 400, so error handling that watches only for 403 can miss this cause.

The message has to come from the developer's own application. Moving the "next step" logic out of the helper and into the reporting tool's backend, which then sends the `user.message` event, resolves it.